RingCentral Phone's listing on the Claude marketplace names 24 tools. One is `about_ringcentral_mcp_tools`. Seven others share the `get_my` prefix: `get_my_call_activity`, `get_my_call_insight`, `get_my_call_recording_metadata`, `get_my_communication_inbox`, `get_my_message_detail`, `get_my_phone` and `get_my_sms_thread`. The plugin's purpose is to help an individual manage personal RingCentral calls, SMS and voicemail from Claude.